Context window size affects how well retrieval augmented generation (RAG) works. RAG is the technique that lets Claude draw on internal knowledge bases or customer support documents to answer domain-specific questions. A larger context window allows the model to incorporate more of the retrieved information, which improves the quality of the generated output. This relationship was stated in the evaluation of the Claude Cookbook guide "Retrieval augmented generation", published July 2, 2024.